**Q: My Claude Code hooks write their own log of tool calls, and separately I export OpenTelemetry events. Can I line the two up?**

Yes, through `tool_use_id`. Claude Code's `claude_code.tool_decision` event, which records whether a tool call was accepted or rejected, carries a `tool_use_id` attribute that uniquely identifies the tool invocation. The value matches the `tool_use_id` that Claude Code passes to hooks.

Have your hook save the `tool_use_id` it receives next to whatever else it captures. You can then join the hook's records to the OTel events on that field and see, for one invocation, both the hook-captured data and the permission decision.